`"toolset_name": "computer"` marks the `tool_use` blocks that come from the `computer_toolset_20260801` toolset in a Claude Messages API response. Each such block has a `name` that identifies a member tool, meaning one of the individual actions in the toolset, such as `screenshot`, `left_click` or `type`. A response that acts on the desktop holds one or more of these blocks and has a `stop_reason` of `tool_use`.

```json
{
  "type": "tool_use",
  "id": "toolu_017nJn3RgSCkTMwuZDb4uUov",
  "name": "screenshot",
  "toolset_name": "computer",
  "input": {}
}
```